# Troubleshooting: the slowest tasks got slower after moving to Haiku 5.5

**Symptom.** An agent on the Claude API was switched from Opus 5.5 to Haiku 5.5 for speed. The median task time (p50) improved, but the 90th-percentile time (p90), which reflects the slowest tasks, got worse.

**Likely cause.** Haiku 5.5 may be writing many more tokens for the same work, which offsets its faster generation. In the Claude Cookbook latency eval of November 2, 2026, with medium effort, adaptive thinking and standard speed, Haiku 5.5 led the lineup at 581 output tokens per second, ahead of Sonnet 5.5 at 236 and Opus 5.5 at 153. It also wrote 2,492 output tokens per task, where Sonnet 5.5 wrote 870 and Opus 5.5 wrote 856.

The effect was clearest at p90 in that eval:

| Setting | p90 | Correct |
|---|---|---|
| Haiku 5.5, high effort | 15.7s | 97.5% |
| Opus 5.5, medium effort | 11.8s | 98.4% |
| Sonnet 5.5, low effort | 7.9s | 95.3% |

Haiku 5.5 at high trailed Opus 5.5 at medium by 3.9 seconds. It trailed Sonnet 5.5 at low by 7.8 seconds, although it scored 2.2 points better than that setting.

**What to check.** Log output tokens per task next to seconds, and report p90 as well as p50 for each model and effort level you try.

**Fix.** Pick the model and effort by running candidates on your own eval, since size and sticker price alone don't predict task time. When the goal is speed, the Cookbook recommends handing a smaller model only the jobs that need little reasoning.